Comparing one year's financial figures with the previous year's, varying the date range, and following a link into Xero for deeper analysis are all possible from a Claude conversation through one marketplace plugin. That plugin is Xero. Its Claude marketplace listing makes these claims and describes the financial summaries that the plugin surfaces as real-time.